**Q: Can Claude rename or remove apps I've already put on Ample Computer, or does the plugin just deploy? Tool names would help.**

Claude can manage existing apps as well as deploy them. The listing for Ample Computer, a hosting plugin in the Claude marketplace, says Claude can list, check, rename and delete your apps. Four tools match those actions:

- `ample_app_list`
- `ample_app_get`
- `ample_app_rename`
- `ample_app_delete`

The plugin's tool list also includes `ample_deploy` and `ample_execution_get`. If you have several apps hosted there and want to tidy up, you could ask Claude to list them, rename the one whose name no longer suits it and delete one you have stopped using.